For the coding agents on an online bootcamp's practice platform, the roadmap has two open items: pick an inference provider this quarter, and turn on risk detection next quarter. The engineer planned to treat them as unrelated tasks.

They are linked. In self-hosted Claude Managed Agents, a team that plans to use risk detection should check its provider (`anthropic`, `bedrock`, `vertex`, `foundry`, or `gateway`) against the risk detection availability details. Doing that now, while the provider is still undecided, fits the general rule for this product: verify provider-dependent features before choosing or switching, because a missing feature doesn't always cause an error. The engineer can add the check to the same list as web tools, region pinning, model fallback, and fast mode, and repeat it if the provider changes later.